**`tool_runner` and the hand-written loop (Claude Cookbook zoom tool, Python)**

`tool_runner` is the Anthropic Python SDK helper that drives a tool-use exchange with Claude. The Claude Cookbook notebook on giving Claude a zoom tool, published November 22, 2025, treats it as a convenience: each thing it does can also be written out with ordinary `client.messages.create` calls to the Messages API. Writing the loop by hand puts four edge cases under the developer's control. These are turns cut off by the token cap, turns paused by the server, capped turns that produced neither a tool call nor text, and calls to unknown tool names.